**Q: I've put real effort into my business profile in Anthropic's Small Business plugin. Am I right that a brand update leaves the unrelated fields alone and asks me before writing?**

You are right on both counts. The brand-style skill has Claude show what will be stored and wait for your yes. That list is Website, Brand colors, Logo and Output preference, plus the Canva brand kit's name and id when the preference is Canva. After approval, Claude updates only those fields in the `## Business context` block, using the exact field names in `smb-onboard/reference/onboard-checklist.md`. The skill's instruction is never to touch the other fields and never to overwrite silently.